**Q: In the Anthropic Terraform provider, how do I point a workflow at another agent I've already defined?**

On the `anthropic_beta_agent` resource, which manages a Claude Managed Agents agent, add an entry to the list `multiagent.multiagent_20261001.workflows.enabled.predefined_agents`. That list holds the predefined agents that a run's plan can use. An entry can use an `agent` block with two optional attributes. `id` is a String that holds the agent ID. `version` is a Number that selects the specific agent version to use, and it must be at least 1 if you specify it.

```terraform
multiagent = {
  multiagent_20261001 = {
    workflows = {
      enabled = {
        predefined_agents = [{
          agent = {
            id      = anthropic_beta_agent.example_beta_agent.id
            version = 1
          }
        }]
      }
    }
  }
}
```

The provider is in public beta, so breaking changes may require configuration updates.